Someone who wants to learn how Anthropic handles personal data has three resources to read, according to the company's own answer about GDPR (the General Data Protection Regulation) and related issues. One is Anthropic's Privacy Policy. Another is its Data Processing Addendum. The third is the set of articles in its Help Center. Anthropic names these three as the materials that explain its handling of personal data.